Each time the telemetry pipeline at a wind-farm operator fails, an administrator hand-edits the permissions of whoever is on call in Claude Enterprise. It is slow at 3 a.m., and the edits differ from one night to the next.

A steadier approach is to prepare the access ahead of time. Create an incident-responders group whose custom role grants the wider access. When an incident opens, add the responder to that group, and keep them in it only while the incident lasts. The Python SDK call is:

```python
client = anthropic.Anthropic()

membership = client.beta.organization.rbac_groups.members.add(
    "rbac_group_01UvWxYzAbCdEfGhIjKlMn", user_id="user_01AbCdEfGh"
)

print(membership.user_id, membership.rbac_group_id)
```

The group ID is the first argument, and the response holds `user_id` and `rbac_group_id`. This step pairs with a temporary spend cap raise through the Spend Limits API, and both changes are undone when the incident closes.